**Someone on my team says we can drop `cache_control` now that we inject instructions as system messages mid-chat. True?**

That would turn caching off. Mid-conversation system messages in the Claude Messages API (`role: "system"` entries inside `messages`) are built to work alongside prompt caching, but they don't enable it. Caching happens only when the request includes `cache_control`, in one of two forms: the top-level automatic caching field, or an explicit breakpoint on a content block:

```json
{ "type": "text", "text": "...", "cache_control": { "type": "ephemeral" } }
```

The system message writes no cache entry by itself. Its benefit is that it leaves an already cached prefix unchanged, so a request with no `cache_control` has no savings for it to protect.